**Q: How can I see an agent's version history from the terminal, just version numbers and creation times? This is for Claude Managed Agents.**

List the versions with the Anthropic CLI (`ant`) and trim each record with `--transform`:

```sh
FIRST=$(ant beta:agents list --transform id -r --max-items 1)
ant beta:agents:versions list --agent-id "$FIRST" --transform '{version,created_at}' --format jsonl
```

The first line stores the first agent's ID in `$FIRST`; substitute another ID if you already know which agent you want. In the second line, the GJSON expression `'{version,created_at}'` keeps only the `version` and `created_at` fields, and `--format jsonl` prints the versions as JSON lines, one object per line. Agents are a beta resource, and the `beta:` prefix makes `ant` set the matching `anthropic-beta` header for you.